Once a Zoom integration is up and running, it does two kinds of work: it reacts to events and it makes API calls. Reactions to events run in callback handlers, while requests to the Zoom APIs go out through the REST wrappers under `client.endpoints.*`. This split describes the processing stage of an app built with Zoom Rivet, according to the Zoom plugin's rivet-sdk skill in the anthropics/knowledge-work-plugins repository.